**Do we need a maintenance window to move all traffic to Claude Platform on AWS at once?**

A hard cutover isn't required. The organization you get by signing up is independent of your existing Anthropic organization, and the two can handle traffic side by side. You could move one service this week and the others later, continuing until everything runs on the new organization.

Tell your finance team that billing stays split while both are active. The existing organization keeps its current billing arrangement, and usage on the Claude Platform on AWS organization is billed through AWS Marketplace.